The `store_config` table of a self-hosted Claude Managed Agents database stores the key that signs workers' tokens. If you replaced that key after taking the backup you restored, delete the restored row so the server generates a new key at startup. On Kubernetes, connect to `<database>` as `<role>` and run:

```sql
DELETE FROM store_config WHERE key = 'worker_token_key';
```

On Docker Compose, run this from the old Compose directory:

```bash
echo "DELETE FROM store_config WHERE key = 'worker_token_key';" \
 | docker compose exec -T postgres sh -c 'psql -U "$POSTGRES_USER" -d "$POSTGRES_DB"'
```